Typing a Claude Managed Agents (beta) stream request at a terminal or in a shell script brings one hazard when previews are wanted: the shell reads a pair of square brackets as a glob pattern. Putting quotes around the URL handles this:

```text
"/v1/sessions/{session_id}/events/stream?event_deltas[]=agent.message"
```

A second option is to write the brackets as `%5B%5D`. Both approaches deliver the same preview opt-in parameter, `event_deltas[]`.